**Q: Before I pitch this to my team, I'd love to know what comes out the other end. If Claude.ai builds a sales report from our CRM data, is it just a wall of chat text I have to paste into a document myself?**

You get an actual document that is ready to download and edit. A sales report that Claude creates from CRM data in Claude.ai contains:

- an executive summary
- data tables of key metrics with visual indicators, such as a color-coded table comparing Q4 with Q3
- segment-by-segment breakdowns, for example Enterprise, Mid-Market and SMB
- trend analysis
- actionable recommendations

You can share the document as it is, edit it yourself, or ask Claude to adjust the visualizations or the analysis.